**Q: Am I right that crm-autopilot keeps a customer's objection word for word instead of summarizing it?**

Yes. The crm-autopilot skill in Anthropic's small-business plugin tells Claude to quote the objection verbatim when it extracts details from a sales call transcript, because a paraphrase loses what made the objection useful. The skill's guide compares two versions. "It's not the price, it's that we'd have to shut down the floor for two days" names a specific problem that the business owner can solve. "Had concerns about implementation" does not, since the two-day shutdown has vanished from it. The call summary itself is short, but the customer's pushback appears in it in the customer's own words.